Placing an API key in `.env` does not help when provisioning the copilot-kit-ag-ui finance assistant, the Claude Managed Agents and CopilotKit quickstart, because the provisioning step never reads that file. The key has to be exported as `ANTHROPIC_API_KEY`, or else the user has to have run `ant auth login`. One of those two is what `ant apply` requires before it can create the quickstart's environment and agent.